**Q: I'd like my bot to react when someone joins, starts sharing or switches their camera on. What events does Zoom RTMS have for that?**

The `RTMS_EVENT_TYPE` enum covers all three. The RTMS reference in the partner-built Zoom plugin for Claude lists these values:

| Value | Name | Meaning |
|---|---|---|
| 0 | `UNDEFINED` | Default |
| 1 | `FIRST_PACKET_TIMESTAMP` | First packet received |
| 2 | `ACTIVE_SPEAKER_CHANGE` | Active speaker changed |
| 3 | `PARTICIPANT_JOIN` | Participant joined |
| 4 | `PARTICIPANT_LEAVE` | Participant left |
| 5 | `SHARING_START` | Screen sharing started |
| 6 | `SHARING_STOP` | Screen sharing stopped |
| 7 | `MEDIA_CONNECTION_INTERRUPTED` | Connection interrupted |
| 8 | `PARTICIPANT_VIDEO_ON` | Camera turned on |
| 9 | `PARTICIPANT_VIDEO_OFF` | Camera turned off |

Your cases are 3, 5 and 8.